**Three OpenSSL 3 commands for an MCP tunnel server certificate**

`openssl verify`, `openssl x509` and `openssl pkey` together check a server certificate that you issued for a Claude Enterprise MCP tunnel. Run them with OpenSSL 3 where `ca.crt`, `tls.crt` and `tls.key` are kept, and swap `docs.abc123.tunnel.anthropic.com` for one of your routes' hostnames.

```bash
openssl verify -CAfile ca.crt -no-CApath -no-CAstore -x509_strict -purpose sslserver \
  -auth_level 2 -verify_hostname docs.abc123.tunnel.anthropic.com tls.crt
openssl x509 -in tls.crt -noout -ext subjectAltName
[ "$(openssl x509 -in tls.crt -noout -pubkey)" = "$(openssl pkey -in tls.key -pubout)" ] && echo "key matches"
```